Letting the Zoom Video SDK for Windows draw a participant's video into your window takes a call to `subscribeWithView(hwnd, aspect, resolution)`, which `unSubscribeWithView(hwnd)` reverses. The display can be adjusted with `setAspectMode(aspect)` and `setResolution(resolution)`. These four methods belong to `IZoomVideoSDKCanvas`, and the Zoom plugin's guide in Anthropic's knowledge-work-plugins repository shows that the canvas comes from the user object through `IZoomVideoSDKUser::GetVideoCanvas()`.

```cpp
user->GetVideoCanvas()->subscribeWithView(hwnd, aspect, resolution)
```